**Sketching a REST client for Claude's IP allowlist. Which URLs and verbs do I need to wire up?**

You need one path and two verbs. The IP allowlist part of Claude's Admin API, which is in beta, lives at `/v1/organizations/ip_allowlist`:

- `GET /v1/organizations/ip_allowlist` returns the organization's current list of IP ranges.
- `POST /v1/organizations/ip_allowlist` replaces that list in full with the ranges you send.

Design the client around the word "replaces". A `POST` is the complete desired state, and every range missing from it is removed. If the stored list has three ranges and your client sends one, the other two are gone, and that single request can block your organization's users and its other systems. Have the client read first, modify the result, and send everything back.